**Q: Reviewing extensions on a server cert we issue for our Claude Enterprise MCP tunnel. I believe extended key usage is mandatory and the key identifier is optional. Correct?**

You have them reversed. `AuthorityKeyIdentifier` is mandatory: it must be present on the server certificate, and it must match the `SubjectKeyIdentifier` of the certificate authority (CA) that signed it. The CA certificate is separately required to have a `SubjectKeyIdentifier`.

`ExtendedKeyUsage` is the conditional one. If the extension is present, it must include `serverAuth`. A certificate without the extension doesn't violate that rule, but one that has the extension and omits `serverAuth` does. Both rules apply only when you issue the MCP tunnel's server certificate yourself.